**Side-by-side script review after a Claude Code effort test**

The side-by-side review is the final step of comparing effort levels in Claude Code. After the same CSV-to-JSON prompt has run at low, default and max effort, you open the `csv_to_json.py` file from each of `effort-low`, `effort-default` and `effort-max` next to one another. All three should work, so the review looks at how much got built in each. That difference is the difference you paid for in tokens.